**I inherited a chat system prompt written for Claude Opus 5.5. It tells the model that previous answers are finished. Any risk on Claude Fable 5.2?**

Yes. That wording likely comes from two sentences offered for Claude Opus 5.5 chat prompts: treat an earlier answer as done, and focus thinking on the new message. When Anthropic tested them on Claude Fable 5.2 at `high` effort, the model thought less on follow-up questions and became far less likely to point out mistakes in its earlier answers.

If you want the model to keep re-examining what it said before, leave both sentences out. For other products, check whether Claude Fable 5.2 still flags its own mistakes with the lines in place before you adopt them.